One shared inbox for answering customers who write by email, Instagram DMs, Facebook Messenger, WhatsApp Business or a website's live chat is a feature described on a plugin page in the Claude marketplace. A customer messaging on WhatsApp Business and another sending an email would both be answered from that same inbox. The claim comes from the listing for "Omnichannel Customer Support - Chatway", the Chatway plugin for Claude.